"We flipped the switch, so why is it reading them one after another?" asks the product manager at a hotel group. The guest-feedback agent has this setting, yet its prompt says only that it analyzes survey exports:

```typescript
multiagent: { type: "multiagent_20261001", workflows: { type: "enabled" } }
```

That TypeScript line turns on dynamic workflows in Claude Managed Agents (beta), which let an agent fan work out to many agents in a run. Enabling them gives the ability to start runs and nothing more. The agent should also be prompted to use it, so the `system` prompt always needs a line that says when:

```text
When you're asked to analyze more than a few survey exports, start a workflow run that reads them in parallel and combines the findings. Analyze one or two exports yourself, without a run.
```

For a particular job, a user can also ask for a run directly in a `user.message`.